**How `"default"` selects a retry model**

`"default"` is the value of `fallbacks` that hands model selection to Anthropic in server-side fallback, the beta Claude Messages API feature for retrying refused requests. The refusal's category drives the choice: the API reruns the request on whichever model Anthropic recommends for that category. The developer therefore has no list of fallback models to write or update. Coverage has a gap, since a category lacking a recommended model gets no retry and the app receives the refusal.